**`--debug` output and your AWS session token**

`--debug` can put your AWS session token into a command's output, so leave it off every command when a CloudFormation deploy for Enterprise Frontier Safeguards (EFS, beta) customer-owned storage fails. Find the reason another way: open the stack's **Events** tab in the AWS CloudFormation console, or run the two read-only commands shown below the deploy command in the **Create in AWS** step. If the cause remains unclear, give your Anthropic account team all of the output.